**I went looking for a way to download the text of what was said in a Zoom meeting. Where does that live in the API?**

Transcripts come through Zoom's Cloud Recording API, at `GET /v2/meetings/{meetingId}/recordings`. The example in the Zoom plugin's AI Companion Integration guide (Anthropic's knowledge-work-plugins repository) parses that response into `data`, keeps the entries of `recording_files` whose `file_type` is `TRANSCRIPT`, `CC` or `SUMMARY`, and fetches each `download_url` with the bearer token. Files whose `file_extension` is VTT are read as text, and JSON files are parsed as JSON:

```javascript
const transcriptFiles = data.recording_files.filter(
  file => file.file_type === 'TRANSCRIPT' || 
          file.file_type === 'CC' ||
          file.file_type === 'SUMMARY'
);

for (const file of transcriptFiles) {
  const transcriptResponse = await fetch(file.download_url, {
    headers: { 'Authorization': `Bearer ${accessToken}` }
  });
  
  if (file.file_extension === 'VTT') {
    const vttContent = await transcriptResponse.text();
  } else if (file.file_extension === 'JSON') {
    const jsonContent = await transcriptResponse.json();
  }
}
```